**Q: I'm a solo dev with a mobile app and nothing running server-side. Every OAuth setup I remember needed a client secret. Same deal for signing in with Claude?**

Not in your case. A desktop, mobile, or CLI app with no back end should be registered in the Claude Console as a public client. A public client sends no credential, so you skip the client authentication setup completely: no client secret and no signed JWT.

Two limits apply. Only a confidential client can add Linked billing. And an app that runs only in a browser can't take this route: it must add a back end and use a confidential client, because the token endpoint doesn't support CORS. Signing in with Claude is in beta.